**Order of testing for multiple latency changes**

Testing several Claude API latency changes takes two stages. Stage one measures each change alone against the current setup. Stage two combines the changes that helped and measures them together. The second stage is needed because effects don't simply add. Where many levers compete, or model and effort are in play, a search over configurations is the alternative to offer.